# Worked Example: A Long VS Code Session on Claude Code 2.1.314

Consider a developer who uses Claude Code version 2.1.314 through the VS Code extension, on a subscription, with telemetry turned off.

The session opens with `/security-review`, a prompt-based command. Earlier versions would have left it untitled, but 2.1.314 gives it an automatic title drawn from that command.

The developer has set `CLAUDE_CODE_DISABLE_CFC_PROMPT`. In this version the variable also keeps the extension from adding the Claude in Chrome instructions to the session's messages. The browser tools are still available if the work calls for them.

Later the developer asks for a donut chart of the findings. The bundled dataviz skill handles donut and pie requests by producing ranked bars or a segmented bar with its values printed. For tick labels it advises full numbers on the y-axis below 10,000, and full horizontal labels below a million where there is room.

The conversation grows past 200K tokens, and the developer steps away. Idle compaction, which 2.1.314 added to VS Code and to Claude Desktop's Code tab, summarizes a conversation of 200K+ tokens that is left idle. Having telemetry off does not prevent this, because the same release made idle compaction run for subscribers in that state. A developer on Bedrock, Vertex, Foundry or an LLM gateway would get it once the one-hour prompt cache is on.

When the developer returns and sends a message, the summary is used if the prompt cache has expired.

The release also improved prompt history, where Ctrl+R matches text inside collapsed `[Pasted text]` pills.